**Inspecting and editing what a self-hosted agent remembers**

Developers who want to view or edit an agent's memories in the Console, use memory versions, or redact content follow the same practice for self-hosted Claude Managed Agents sessions as for cloud ones. Memory reads and writes can be followed in the event stream, where they show up as regular tool events. These features carry over because the files in a self-hosted sandbox are only a working copy. The authoritative copy is the memory store that Anthropic holds.